**Two rules for resending `thinking` blocks**

`thinking` blocks from Claude Fable 5.2 come with one rule about content and one about accounts. On content, each block goes back to the Messages API unmodified on every turn, and a block that is empty is no exception. On accounts, the API drops any Claude Fable 5.2 block that a different account generated. A saved conversation should accordingly be replayed through its originating account, or through one that is linked to it.